**Post-incident review: a Rust service's first release on Amazon Bedrock**

**What happened.** A ticket-summarizing service built on Anthropic's Rust SDK was pointed at Claude Opus 4.6 on Bedrock's `bedrock-runtime` endpoint, and its requests returned 400 errors.

**Cause.** The client builder set the bearer token and region but left out the version header. The latest SDK sends API version `2026-10-21` by default, which models numbered 4.6 or lower don't support on Bedrock. In Rust, calling such a model, here `us.anthropic.claude-opus-4-6-v1`, requires `anthropic-version` to be `bedrock-2023-05-31`.

**Fix.**

```rust
use anthropic::platforms::bedrock;

let client = bedrock::ClientBuilder::from_env()
    .auth(bedrock::Auth::ApiKey("your-bearer-token".into()))
    .region("us-west-2")
    // Required for models numbered 4.6 or lower
    .default_header("anthropic-version", "bedrock-2023-05-31")
    .build()?;
```

The `.auth(...)` call was already correct: a Bedrock bearer token is wrapped in `bedrock::Auth::ApiKey`.

**Other gaps found during review.** The service's design still relied on two features that `bedrock-runtime` lacks, and each has a replacement.

- It planned on server-side fallback through the `fallbacks` parameter. On this endpoint the client-side fallback pattern is used instead.
- It planned on automatic prompt caching through the top-level `cache_control` field. Prompt caching itself works on `bedrock-runtime`, but it has to be set up with explicit cache breakpoints.

**Follow-up actions.**

1. Replace `fallbacks` with client-side fallback.
2. Move caching to explicit breakpoints.
3. Turn on Bedrock's invocation logging service, which can log prompts and completions, and keep activity logs for a rolling window of at least 30 days. That is Anthropic's recommendation for understanding activity and looking into possible misuse. One reviewer asked whether logging exposes ticket text to either vendor. It doesn't: enabling it grants no content access to AWS or to Anthropic.